**Fable model IDs in Claude Code**

`claude-fable-5-2`, `claude-fable-5-1` and `claude-fable-5` are the model IDs of the three Fable models that Claude Code supports. They correspond to Fable 5.2, Fable 5.1 and Fable 5, in that order. A model ID is the string you give to the `--model` flag or to the `ANTHROPIC_MODEL` environment variable in a terminal session.

```bash
claude --model claude-fable-5-2
claude --model claude-fable-5-1
claude --model claude-fable-5
```